# How to get help with Claude Code

Help for Claude Code is available inside the terminal session and outside it. These steps begin with the options inside the session.

1. **List the commands.** With Claude Code running, type `/help`. It shows the available commands, and it is a session command, so it is typed inside Claude Code after it starts.

2. **Browse as you type.** Enter `/` to see the commands and skills available to you. Tab provides command completion, ↑ brings up command history, and `Shift+Tab` cycles permission modes, the setting for which actions Claude can take without asking first.

3. **Ask Claude about the tool itself.** Claude answers questions about its own capabilities as well as about your project. A broad version is:

   ```text
   what can Claude Code do?
   ```

   A "how do I" question suits a specific goal:

   ```text
   how do I create custom skills in Claude Code?
   ```

   Compatibility questions work too:

   ```text
   can Claude Code work with Docker?
   ```

4. **Take a course.** Claude Academy, at https://academy.claude.com/, offers free self-paced courses. One of them is Claude Code 101, at https://academy.claude.com/courses/claude-code-101.

5. **Ask other people.** The Discord server at https://www.anthropic.com/discord is the community venue for tips and support.

When you are finished with a session, leave it by typing `/exit` or by pressing Ctrl+D twice.